The Claude Cookbook guide "Classification with Claude" (May 19, 2024) lists four prerequisites, one of them optional. Readers need Python 3.11+ with basic familiarity, an Anthropic API key, and an understanding of classification problems. A VoyageAI API key is the optional item, because the embeddings that the guide uses are pre-computed. Those embeddings represent the labeled training examples that the insurance support ticket classifier searches by similarity during retrieval-augmented generation (RAG).